Writing a change ticket for a manufacturing company, Beatrix lists one application to approve so that staff can ask Claude about their Outlook and Teams content. She is the Global Administrator, has no Claude account, and needs the exact identifiers for the ticket.

The ticket needs two entries. Claude's Microsoft 365 connector uses two apps in the Microsoft tenant, the company's organization in Microsoft Entra:

| App | App ID |
|---|---|
| M365 MCP Client for Claude | `08ad6f98-a4f8-4635-bb8d-f1a3044760f0` |
| M365 MCP Server for Claude | `07c030f6-5743-41b7-ba00-0a6e85f37c17` |

A Global Administrator who approves without a Claude account must add both apps and approve both. Beatrix adds each one through Microsoft Graph Explorer, then opens an admin consent link for each. When both are approved, she tells the Claude Owner that people can connect.